**For a quick CI check of preserved thinking I send 200 one-shot prompts and assert no drops. Good enough?**

That test can't fail, so it proves nothing. The Claude API's preserved-thinking check examines `thinking` blocks that you send back in a later request, and the first request of any conversation replays none.

Two other setups give the same empty pass. Short turns may return no thinking block to replay, and a harness that strips thinking before resending leaves nothing to check. Use multi-turn conversations that really carry thinking forward, and on every run read the replayed-thinking count before the drop count. If the replayed count is zero, treat the run as unmeasured rather than clean.